**Q: If I kick off some Claude Code work in the cloud on a repo from our self-hosted GitHub, can I bring it over to my terminal later? I'm not sure what that's called.**

The feature is called teleport, and it works with GitHub Enterprise Server (GHES). A teleport session is one that you move between the cloud and your terminal, and the `--teleport` flag performs the move. Claude Code lists teleport sessions as supported for GHES, alongside cloud sessions, which you start with `claude --cloud` or at claude.ai/code. Your organization needs a Team or Enterprise plan for GHES support, and an Owner connects the GHES instance to Claude Code once for everyone.